**Q: I have a fairly ambitious Claude skill in mind, with scripts and lots of branches. What order should I build it in?**

Begin small. Write basic instructions in Markdown in skill.md, the skill's core file, before adding any complex scripts; you can always expand the skill later. While writing those instructions, include example inputs and outputs in skill.md, because they help Claude understand what success looks like.

From there, grow the skill in steps and test after each significant change instead of building the entire complex skill at once. Testing means trying prompts that should trigger the skill and reviewing Claude's thinking to confirm it loads. When you do reach the scripts, add them with caution.